The memory-management skill in Anthropic's productivity plugin (repository anthropics/knowledge-work-plugins) states its goal as "Transform shorthand into understanding". It illustrates this with a made-up request and the decoded version that Claude is meant to produce:

```
User: "ask todd to do the PSR for oracle"
              ↓ Claude decodes
"Ask Todd Martinez (Finance lead) to prepare the Pipeline Status Report
 for the Oracle Systems deal ($2.3M, closing Q2)"
```

The people and deal are fictional. According to the skill, the original request is meaningless without memory, while memory resolves it into a person, a report and a deal.